A team that wants recording events to reach one microservice and user events to reach another, or that wants development traffic kept away from its production endpoint, can set up more than one Zoom webhook subscription. Grouping by event type and directing different events to different endpoints are further uses of the same approach. All four purposes are listed under "Multiple Subscriptions" in `skills/webhooks/references/subscriptions.md`, a file of the partner-built Zoom plugin for Claude in Anthropic's `knowledge-work-plugins` repository.